**Questions about conversation continuity with Claude's client-side refusal fallback**

These answers cover the beta middleware in the Python, TypeScript, C#, Go, Java, PHP, and Ruby SDKs, which retries a Claude API request on listed fallback models after `stop_reason: "refusal"`.

*Can a message thread carry the conversation across a fallback?*
No. A thread keeps a single model, whereas the middleware's retry has a new `model` and the same `thread`. For a continue request, the result is `thread_fingerprint_mismatch`. Omit `thread`.

*My code never sets `thread`. Why do I see that error?*
The tool runner uses a thread by default. Turn the thread off when you combine the runner with the middleware.

*How do later requests start at the fallback entry?*
Share a `BetaFallbackState`. It remembers which list position took over, and requests using it begin from there. Make one for each conversation, or for a broader group that should switch together. In Python, create `BetaFallbackState()` and wrap calls in `with state:`. In TypeScript, pass `new BetaFallbackState()` as the `fallbackState` request option.

*Does the state survive a restart?*
It doesn't, because it's held in memory. Persist the index and assign it to a new state. Use `index` for Python, TypeScript, PHP, and Ruby, `Index` for C#, `Index()` with `SetIndex()` for Go, and `index()` for Java.

*Why did a restored state raise an error after I edited the list?*
Check whether the list got shorter. The index is a position in the fallback list, and pairing a state with a shorter list raises an error.